Fast mode is a Claude Platform option for Claude Opus 5.5. According to Anthropic, it delivers up to 2.5x faster speeds, and it is billed at 2x standard pricing. The standard prices listed for Opus 5.5 are $4 / MTok (per million tokens) for input and $20 / MTok for output. The 2.5x figure is an upper limit, stated as "up to."